A beekeeper who codes in the winter has written a hive-inspection logger that sends field notes to the Claude API for tidying. Before the season starts, she has two chores: top up the account's credits and swap in her farm's card for her personal one. She has been clicking around looking for two separate settings screens.

Both jobs happen in one place. The Billing page of the Claude Console, at `platform.claude.com/spending/billing`, is where a Claude API account buys credits and where it manages payment methods. She opens that page, updates the card, and then purchases credits. Standard accounts pay with major credit cards, the minimum credit purchase is $5 USD, and all payments are in USD. Once the logger is running, the Claude Console also offers usage tracking.